`okonkwo-campaign.md` is a worked example shipped with the social-content-engine skill, part of Anthropic's small-business plugin in the GitHub repository anthropics/knowledge-work-plugins. It follows a sample business, Okonkwo Mechanical, an HVAC company with four techs run by Ray Okonkwo. Titled "Worked example — Okonkwo Mechanical, July," the file walks through a social media run for that month: Claude builds a content calendar, generates designs in Canva and writes captions and an email in the owner's voice.